# Worked example: was the advisor worth 2.1 times the cost?

The advisor strategy on Claude Platform has one model, the executor, run the agent loop and escalate to a frontier model when it needs a plan or a correction. It targets serial work with occasional hard spots, and the frontier bill tracks how frequently the executor gets stuck. Agentic coding matches that description, which makes Anthropic's internal agentic-coding benchmark a useful case to read.

**The configuration.** Claude Opus 5.5 at `high` effort was the executor, and Claude Fable 5.1 was the advisor.

**The numbers.**

- Consultations: about 1.4 per attempt
- Score: 90.1%, which is 1.7 points above Opus 5.5 alone at the same effort
- Cost: $2.92 USD per attempt, about 2.1 times the executor alone

**First reading.** Against that one baseline, the pairing looks like a small gain, although 1.7 points sits at the edge of run-to-run noise.

**Second reading.** The test for any multimodel pairing is the single model's whole curve of score against spend. Plotted that way, the result falls about on Claude Opus 5.5's own effort curve. The advisor purchased roughly what additional effort purchases.

**Applying it to your workload.** Repeat the comparison on your own tasks, and include the same model at lower effort and the next model down running alone. Build the pairing only if it clears the single-model curve. The verdict also has a shelf life: an advisor hands over only the capability its executor is missing, and each model release shifts both that gap and the price ratio. Rerun the comparison at every release.